**Walk me through the subtask example in SEP-1686. Who starts the child tasks, the server?**

The client starts them. In the nested task example of SEP-1686, the Model Context Protocol (MCP) tasks proposal created 2025-10-20, the client polls the parent task `deploy-123` with `tasks/get` and finds a `childTasks` list in the reply. It launches each subtask with `tools/call`, passing `_meta` such as:

```
{taskId: "build-456", parentTaskId: "deploy-123"}
```

The client then polls each child with `tasks/get`. After the parent reports `completed`, the client calls `tasks/result` on the parent to fetch the output. This flow illustrated future work and was not part of the defined design. SEP-1686 records the experimental `2025-11-25` tasks feature, and the current specification is authoritative.